After signing in to Claude for Government from the Claude Code command-line tool (early access), a tester needs to see which provider, address, and settings the session is using. A correctly connected session lists **Enterprise managed settings (remote)** among its **Setting sources**, gives the agency's own gateway address as **Gateway URL**, and names **Cloud gateway** as the **API provider**. All three values appear when the tester types a command at the Claude Code prompt rather than in the terminal shell: `/status`.